An organization setting controls whether members see a usage ring in the message box, and until that setting has been set it reads as off. The Claude Compliance API represents the unset earlier state as a null `previous_value`; otherwise the before and after values are booleans, though `current_value` may be null too. When the setting changes, `GET /v1/compliance/activities` reports it inside a `ClaudeOrganizationSettingsUpdated` activity, as an `updates` entry whose `type` is `member_usage_ring_enabled`.